**Q: Newbie question. After my agents have been running under openshell-policy for a while, how would I look back and see what happened to their network access?**

The `openshell-policy` quickstart in anthropics/claude-quickstarts, which governs Claude Managed Agents in NVIDIA OpenShell sandboxes, keeps a record for this. It is one ledger in which every proof, every decision, every stop and every change of policy is a line. Beside the ledger, the quickstart keeps every connection that OpenShell allowed or denied. Each item carries the session and the agent it concerns, so you can tell which agent and which session a given decision or connection belongs to.